Which model a Claude Managed Agents agent uses is part of the agent's definition, next to its name, its MCP server declarations and its tools. Go code writes the identifier, such as `claude-opus-5-6`, inside a small config struct when calling the beta method `client.Beta.Agents.New`:

```go
agent, err := client.Beta.Agents.New(ctx, anthropic.BetaAgentNewParams{
    Name: "GitHub Assistant",
    Model: anthropic.BetaManagedAgentsModelConfigParams{
        ID: "claude-opus-5-6",
    },
})
if err != nil {
    panic(err)
}
```

The identifier lands in `ID`, the struct is `anthropic.BetaManagedAgentsModelConfigParams`, and the parameter holding it is `Model`.